Someone who prefers to manage PATH personally can stop the Claude Code installer from changing it. The opt-out is an environment variable, `CLAUDE_CODE_INSTALL_SKIP_PATH`, with the value `1`. It also works as a troubleshooting clue: when an install succeeds but a fresh terminal reports that `claude` is not found, having set this variable to `1` explains why the installer made no PATH change, and the install directory has to be added manually.